**Auto mode for `claude -p` and the Agent SDK**

Auto mode is a Claude Code permission mode in which a classifier model reviews tool calls, so a `claude -p` or Agent SDK run needs no list of approved calls beforehand. It requires a supported model, and an organization can turn it off.

CLI:

```bash
claude -p "Run the test suite and fix any failures" --permission-mode auto
```

TypeScript Agent SDK:

```typescript
const options = {
  permissionMode: "auto"
};
```

Python Agent SDK:

```python
from claude_agent_sdk import ClaudeAgentOptions

options = ClaudeAgentOptions(permission_mode="auto")
```